**Where the Claude Files API is available**

The Files API lets a developer upload a file once, receive a `file_id`, and use that identifier in later requests instead of sending the content again. Two Anthropic APIs can consume those files. The Messages API takes a `file_id` inside a `document`, `image` or `container_upload` block. Managed Agents mounts files in a session's sandbox or takes a `file_id` in a `user.message` event.

Support depends on the platform through which Claude is reached, and four platforms offer the Files API:

| Platform | Files with the Messages API | Files with Managed Agents |
| --- | --- | --- |
| Claude API | Available, all models | Available, all models |
| Claude Platform on AWS | Available, all models | Available, all models |
| Claude Models on Google Cloud (Anthropic managed) | Available, all models | Available, all models |
| Microsoft Foundry (hosted on Anthropic) | Available, all models | Not listed |

The first three rows are identical. On the Claude API, on Claude Platform on AWS, and on Claude Models on Google Cloud (Anthropic managed), an uploaded file works with either API, and the choice of model does not limit Files API availability.

Microsoft Foundry (hosted on Anthropic) is the one row that differs. There the Files API works with the Messages API on every model, while Managed Agents does not appear among the APIs supported for files. The variation across platforms therefore lies in which API can use the file, and never in which model has the Files API.